**How can I tell whether my multiple-choice Claude eval can be passed through pattern-spotting, without understanding the questions?**

Score a trivial baseline that makes no attempt at the task. Two options are a no-op baseline, which does no real work, and a majority-class baseline, which always gives the most common label. Compare its score with chance.

If the baseline lands well above chance, your eval contains annotation artifacts: surface patterns in the data, such as question length, keywords or option order, that give away the answer. In a multiple-choice set, that could be the correct option sitting in the same position most of the time. The eval is then partly measuring the artifact, and a model's score on it partly reflects those patterns instead of the ability to solve the task.